**Can a Claude agent reason again after a tool call, and hold on to that reasoning for the next turn?**

Yes. An agent built on the Claude API with thinking, the feature that lets Claude reason through a problem, can reason between tool calls and keep its reasoning from one turn to the next. The tutorial "Build an agent that thinks across tool calls" does this with a small inventory agent: https://platform.claude.com/docs/en/build-with-claude/thinking/examples/think-with-tools-across-turns.

Which earlier thinking blocks stay in the context depends on the model, and the ones that stay are billed as input tokens. Prompt caching bills earlier turns, thinking included, at the cache read rate. Keep the thinking settings the same so the cache keeps matching.